Apple's simulator tooling doesn't ship with Claude Desktop, so the simulated devices have to come from Xcode with its iOS platform installed. Alongside Xcode, you need a Mac running macOS 15 or newer and a Claude Desktop version of v1.24012.0 or later. Have all three ready before a session begins if you want Claude to run your app in the iOS Simulator pane, the public beta feature of Claude Code Desktop that streams the simulator screen beside the conversation.